**Recovering MCP change notifications after a lost channel**

If the channel under a long-lived notification stream is lost, the Model Context Protocol (MCP) client is the party that acts. The 2026-07-28 specification ties the stream's state to the request that created it. To receive list changes and resource updates again, the client sends that request once more, which means re-issuing `subscriptions/listen`.